**My SDK call to replace the Claude IP allowlist errored. Safe to assume nothing changed?**

I normally treat an exception as "didn't happen" and fire the request again straight away.

**Answer:** Don't assume that here. An SDK can retry a request by itself, so one call in your code may be several attempts. With the Claude API's beta Replace IP Allowlist endpoint (`POST /v1/organizations/ip_allowlist`), the error you see can follow an earlier attempt that did apply. Wait a few seconds, then read the allowlist before you retry. If it already holds the ranges you wanted, there is nothing to resend. If it doesn't, base the new request on that read and its `ip_ranges_version`.